To do well in a marketplace, a Claude Code slash command should be discoverable, professional, reliable, maintainable and user-focused. Those five qualities come from the plugin-dev plugin's command-development skill, whose reference file `marketplace-considerations.md` collects them under the heading Marketplace Success. That heading sits between the other two groups of the best practices summary, Distribution Design and Quality Standards.